**`modelOverrides` for a gateway's model name in Claude Code**

A `modelOverrides` entry maps an Anthropic model ID to the ID that your gateway or provider uses for the same model. The Anthropic ID is the key and your own ID is the value:

```text
"claude-opus-4-8": "my-gateway-opus"
```

Add such an entry when Claude Code warns that it doesn't recognize your ID even though the underlying model is one it knows. The mapping gives Claude Code the model's real context window in place of an assumed one. A `modelPicker` row that lists your ID with `behavesAs` set to that model is an alternative.